Luis, a field sales rep, heard that his company now lets employees save a copy of their Claude chats. He works mostly from his phone and has scrolled through every menu in Claude for Android without finding the option.

His company's administrators turned on "Allow members to export their own data," a setting that Owners and Primary Owners control under Organization settings > Data and privacy. With it on, members of the organization can export their own data, but only from Claude on the web or Claude Desktop. These exports aren't available in Claude for iOS or Claude for Android, which explains the empty search. Luis needs to use Claude on the web or Claude Desktop, open Settings > Privacy (https://claude.ai/settings/data-privacy-controls), and start the export there.